**Q: How do I get from a peer multiple to a share price for the company I'm valuing?**

It takes three steps in the valuation reference of the initiating-coverage skill, in Anthropic's anthropics/financial-services repository. Multiply the target's metric, such as Next Twelve Months (NTM) EBITDA, by the selected multiple, such as EV/EBITDA, to get implied enterprise value. Subtract net debt to reach equity value. Divide by shares outstanding for the implied price per share. The reference's illustrative example:

```
Target Company NTM EBITDA = $500M
Selected EV/EBITDA Multiple = 11.0x
Implied Enterprise Value = $500M × 11.0x = $5,500M

Less: Net Debt = $1,000M
Equity Value = $4,500M

Shares Outstanding = 100M
Implied Price Per Share = $45.00
```